In the design notes for a bike-share rebalancing agent, a junior engineer wrote: "The second-opinion feature qualifies for zero retention, so retention settings can't affect which model we consult." The tech lead marks the sentence as half right.

The true half: the advisor tool, a beta feature that lets an executor model get guidance from an advisor model, is eligible for zero data retention. Advisor output is returned in the API response, and nothing is stored server-side afterward.

The false half is the conclusion. Restrictions apply to Covered Models, such as Claude Opus 5.6. These require 30-day data retention unless the organization qualifies to use them with zero data retention, and that stays so when one serves as the advisor. An organization or workspace that doesn't meet the requirement sees the request fail. Claude Opus 5.5 isn't a Covered Model and can advise the same executors.